**Planning GitHub access for a sandbox you run**

When a Claude Managed Agents (beta) agent must work on GitHub code and its sandbox lives on your machines, plan to mount the repository yourself, because Anthropic won't do it there. Expect a related gap too: repository skill discovery is unavailable in a self-hosted sandbox. The mounting work lands on you because the session resource for GitHub repositories exists only for cloud environments. Its name is `github_repository`.